**Turning off a virtual camera, Zoom Video SDK on Windows. Which call?**

`stopVideo()`, called on the video helper. The Windows Send Raw Video example in the partner-built Zoom plugin (anthropics/knowledge-work-plugins), which injects custom video frames as a virtual camera, wraps this in a function named `StopVirtualCamera()`. That function fetches the `IZoomVideoSDKVideoHelper` from `sdk->getVideoHelper()` and calls `stopVideo()` only when the returned pointer is not null:

```cpp
void StopVirtualCamera() {
    IZoomVideoSDKVideoHelper* videoHelper = sdk->getVideoHelper();
    if (videoHelper) {
        videoHelper->stopVideo();
    }
}
```

It is the counterpart of the example's `StartVirtualCamera()` function, which registers the custom source with `setExternalVideoSource` and then calls `startVideo()`.